**Ten minutes after sending customer-billed requests, our User profiles page shows nothing. And when it does update, how do I read it?**

Give it longer. The operator's User profiles page in the Claude Console (https://platform.claude.com/customers/user-profiles) refreshes about once an hour, and an individual request can take a few hours to appear.

Once it does, a request that you billed to a customer through Linked billing (Claude Platform OAuth, beta) adds to **Requests** and **Tokens**, while **Your spend** doesn't include it. That split is expected, since the customer's organization paid. For quicker evidence during testing, the test customer's Linked platforms page shows your app's spend against the cap within about a minute.